Newcomers who want to know when Claude Cowork is the right tool, which workflows to hand over to it, and what first steps to take can find those three topics in an article dated June 3, 2026. Its author is Anthropic's growth marketing lead, Austin Lau, and its title is "Best practices for getting started with Claude Cowork".